Halfway through describing a support-triage agent, Amara realizes she has no API key yet and fears the build will stall. The launch-your-agent skill for Claude Code (anthropics/launch-your-agent) follows the rule "heads-up early, hand over late". As soon as a credential is inevitable, whether an API key, connector token or webhook, it tells her where to get it and stages everything keyless meanwhile, so she fetches it in parallel. At handover it checks the shell environment first and skips the request if the key is already exported. Otherwise it pre-creates `my-agent/.env` (chmod 600, gitignored), and she either pastes the key into that file via its absolute path or exports it in her own terminal. The one hard rule is never to put the key into chat. A key that touches a transcript gets rotated.